**Q: Does waiver work the same way for attorney-client privilege and work product, as far as the privilege-log-review skill is concerned? I've been treating them as one doctrine.**

It doesn't. The privilege-log-review skill, which belongs to the litigation-legal plugin in Anthropic's claude-for-legal repository, says that waiver doctrine differs by privilege type. Attorney-client privilege waiver is described as often broad, because subject-matter waiver can sweep in related communications on the same topic. Work-product waiver is described as narrower. Since the two differ, the skill has Claude confirm the forum's waiver doctrine separately for each privilege claimed before it recommends producing anything.